**Design note: Git transfer and skill limits for a self-hosted Claude Managed Agents server**

A self-hosted Claude Managed Agents server bounds Git traffic at three levels, and bounds skill metadata with two more settings. This note records what each limit measures.

| Setting | What it caps | Default | Bounds |
| --- | --- | --- | --- |
| `git.max_concurrent_transfers` | Git requests that one server carries at once | `32` | Minimum `1` |
| `git.max_session_transfer_bytes` | One session's Git traffic on one server | `8589934592` (8 GiB) | `0`, or at least `1048576` |
| `git.max_push_bytes` | Bytes sent by one push | `2147483648` (2 GiB) | Minimum `1048576` |
| `skills.max_name_chars` | Length of a `SKILL.md` file's `name` | `64` | Maximum `255` |
| `skills.max_description_chars` | Length of a `SKILL.md` file's `description` | `1024` | |

The session limit counts uploads and downloads together, so clones and pushes draw on the same total. It isn't a lifetime total, because the count restarts at zero whenever a sandbox picks up the session. Once a session reaches the limit, the server answers its next Git requests with a `403`. A value of `0` removes this limit.

The push limit applies to each push separately. With the defaults, a single push can send up to 2 GiB while the session as a whole can move 8 GiB. The concurrency limit is counted per server rather than per session.

For a deployment with large repositories and longer skill names, the YAML settings file might contain:

```yaml
git:
  max_session_transfer_bytes: 0
  max_concurrent_transfers: 16
skills:
  max_name_chars: 128
```

The skill limits also have environment variables, `CMA_SKILLS__MAX_NAME_CHARS` and `CMA_SKILLS__MAX_DESCRIPTION_CHARS`.